**`client.Organization.Get` in the Anthropic Go SDK**

`client.Organization.Get` retrieves organization information in the Anthropic Go SDK (anthropic-sdk-go). Its only argument is a `context.Context`: there is no organization ID string and no params value to fill in. The method calls GET /v1/organizations/me, and its two return values are a pointer to `anthropic.OrganizationInfo` and an `error`.

```go
// client is the SDK client, ctx is a context.Context
info, err := client.Organization.Get(ctx)
```